Ingrid, a game designer, wants a sound when Claude Code asks for permission and an on-screen message when it waits for her. She needs actual commands to copy.

The claude-automation-recommender skill's hooks-patterns reference (claude-code-setup plugin) gives example Notification hooks, which run when Claude Code sends notifications:

```json
{
  "hooks": {
    "Notification": [
      {
        "matcher": "permission_prompt",
        "hooks": [
          {
            "type": "command",
            "command": "afplay /System/Library/Sounds/Ping.aiff"
          }
        ]
      },
      {
        "matcher": "idle_prompt",
        "hooks": [
          {
            "type": "command",
            "command": "osascript -e 'display notification \"Claude is waiting\" with title \"Claude Code\"'"
          }
        ]
      }
    ]
  }
}
```

For `permission_prompt`, which fires when Claude requests permissions, `afplay` runs on `Ping.aiff`. For `idle_prompt`, which fires when Claude has been waiting for input for 60+ seconds, `osascript` displays "Claude is waiting" with the title "Claude Code". The inner double quotes are escaped in the JSON, which goes in `.claude/settings.json`.